`endpoint_url`, a read-only string on each item of the `anthropic_beta_telemetry_destinations` data source in the Anthropic Terraform provider, is the base URL of the telemetry destination's OTLP/HTTP endpoint, exactly as registered. When delivering, the API appends the per-signal path, such as `/v1/traces`, to this base URL. The exception is a destination whose `traces.endpoint_url` is set; in that case the path is not appended.